To save money, Rafael turned Claude Opus 5.5 down to its lowest thinking level in the agent that repairs plugins for his point-of-sale product. More tickets now bounce back to his two developers, and he wants a sense of what restoring the normal level would buy.

The control is effort, chosen per request on Claude Platform, and the default for Opus 5.5 is `medium`. Anthropic measured both levels on its SWE-bench Pro subset, priced as a customer is billed; these scores are not comparable to the public leaderboard.

| Effort | Tasks solved | Cost per solved task |
| --- | --- | --- |
| `low` | 87.4% | $0.12 USD |
| `medium` (default) | 92.8% | $0.22 USD |

The higher level solved more tasks and cost more for each. Rafael should run both on his own tickets and count what each bounced ticket costs downstream.